A lab technician added her group's plugin catalog to Claude Code straight from the department's shared drive. The plugins don't load, and `claude plugin list` says the marketplace (the catalog Claude Code installs plugins from) `is added but ignored`, followed by `Its location is on a network drive, has "." or ".." in its path, or couldn't be checked`.

Claude Code ignores a marketplace when its directory is on a network location, has a `.` or `..` segment in its path, or couldn't be checked. The same test covers the local path it was added from, in which case the sentence is about `The folder or file it was added from`.

A marketplace added from a folder or file must be re-added from a copy on her own computer, so she copies the folder locally. The exception is a network-drive folder, which she could trust by declaring it under `extraKnownMarketplaces` in user or managed settings.